An aquarium supply store leaves all chat history to the Claude Agent SDK, running Claude Opus 5.5, and its developer assumes that earlier reasoning is therefore safe. The code, however, rebuilds the system prompt on each turn to include current fish stock.

That detail removes the exemption. Preserved thinking binds each `thinking` block to the top-level `system` prompt, the `tools` and all earlier messages. The Claude Agent SDK spares an application the migration only when two conditions hold: the SDK manages the conversation history, and the system prompt given to it stays the same. The store meets the first and fails the second, so its prompt-building code is in scope for the migration.

Where Claude Code, claude.ai or Claude Managed Agents manages the conversation history, there is nothing to migrate.